A freelance consultant has a mixed client list this quarter: a struggling retailer, a wind farm developer, a company buying a rival, and a fund purchasing a business with borrowed money. She wonders whether one toolkit covers all four.

The `creating-financial-models` skill, a custom skill for Claude in Anthropic's claude-cookbooks repository, supports four model types:

1. Corporate valuation: mature companies with stable cash flows, growth companies with J-curve projections, and turnaround situations.
2. Project finance: infrastructure projects, real estate developments and energy projects.
3. M&A (mergers and acquisitions) analysis: acquisition valuations, synergy modeling and accretion/dilution analysis.
4. LBO (leveraged buyout) models: leveraged buyout analysis, returns analysis with IRR (internal rate of return) and MOIC (multiple on invested capital), and debt capacity assessment.

Her retailer fits the first type as a turnaround, the wind farm the second, the acquirer the third and the fund the fourth.